Ingrid does rendering work for an animation studio, and one of her connected tools takes many minutes to finish a job. She works in VS Code, often hands work to subagents, and wonders whether those slow calls are supported there.

Such long-running tool calls are called MCP tasks, and Claude Code 2.1.347 added them in more places: in forks, in subagents in VS Code and Claude Desktop, and in both of those apps on Bedrock, Vertex and Foundry. Ingrid's subagents in VS Code are covered, and so is a colleague who uses Claude Desktop on Vertex.

Anyone who does not want MCP tasks can turn them off with an environment variable:

```bash
CLAUDE_CODE_DISABLE_MCP_TASKS=1
```